# Decision guide: what `managed-mcp.json` does in each kind of Claude Code session

`managed-mcp.json` is the administrator's file for exclusive control of Claude Code's MCP servers, and its effect depends on where a session runs. Identify the session type first. The flag behavior below assumes Claude Code can read and parse the deployed file.

**Developers launch Claude Code on workstations.** Tell them not to pass servers with `--mcp-config`. Doing so ends the launch with `You cannot dynamically configure MCP servers when an enterprise MCP config is present`.

**Cloud sessions run on a host you control, such as a self-hosted runner.** Decide whether the file belongs on that host. If it's there, Claude Code starts but skips the claude.ai connectors and other servers the cloud host hands over through `--mcp-config`, a few exceptions aside. Setting `allowAllClaudeAiMcps`, the key that lets claude.ai connectors load beside the managed set, doesn't bring a cloud session's connectors back. Users see no in-session notice, so inform them yourself. To learn what was skipped, read the warning on Claude Code's stderr, which a self-hosted runner logs at `debug` level.

**A script passes `--strict-mcp-config`.** Remove it in either environment. The flag requests a replacement of the managed set, and Claude Code exits at startup on workstations and in cloud sessions.

**People use the desktop app's local or SSH sessions.** Don't count on the file for connectors there: no `managed-mcp.json` affects the connectors the desktop app delivers to those sessions.

**Users add their own servers to Claude Desktop.** In local Code tab sessions these load even when the file's server map is empty. Blocking them takes `allowedMcpServers` set to `[]` and `allowManagedMcpServersOnly` set to `true`, placed where Claude Desktop reads your lists, with `desktopMcpServersListScope` not set to `"off"`.